The "Signature Formula Reminder" in the Zoom plugin's webhooks runbook (partner-built, Anthropic's knowledge-work-plugins repository) shows how to compute the expected signature of a Zoom webhook:

```text
payload = "v0:" + x-zm-request-timestamp + ":" + raw_body
expected = "v0=" + HMAC_SHA256(webhook_secret, payload)
```

The payload joins the prefix `v0:`, the value of the `x-zm-request-timestamp` header, a colon and the raw request body. The expected value is `v0=` followed by the HMAC-SHA256 of that payload under the webhook secret.